# Choosing the right kind of standing work in Claude Tag

Claude Tag accepts standing work from any Slack channel that Claude is in. The general term is a routine, a job that runs on a schedule. Match the need to the form below.

**You want news from other channels brought to yours.** Use a channel watch, and name both the channels and the topic, since that pairing keeps the watch useful. An example is "watch #product-announce, #eng-announce, and #design-announce. Once a day, post here if anything is relevant to user education. Skip days with nothing." A watch can include the channel you are in.

**You want to hear about activity on one pull request.** Use a pull request subscription, which wakes Claude on activity such as a comment, a failed check, or a merge. It is the only way Claude Tag reacts to GitHub events. A routine that fires on every new pull request, or on another repository event, can't be set up from Slack.

**You want diagnosis to start when a monitor fires.** Schedule an alert investigation. Claude checks the alerting dashboard at the interval you give and posts a first-pass diagnosis only when something has changed. A monitoring connection such as Datadog or PagerDuty is required.

**You want incoming requests answered, deduplicated and routed.** Set up automatic triage, which is a standing role and has no schedule. Open the message with "remember for this channel" so that it is saved to channel memory and applies to everyone's threads. The role acts when someone tags Claude on a request, so add a weekly rollup routine to sweep the posts that never tagged Claude.